`BetaNewOrganizationWebhookEndpoint` is the object that the Claude API returns from `POST /v1/organizations/webhooks`, the beta call (header `anthropic-beta: webhooks-2026-10-07`) that creates an organization webhook endpoint. It describes the new endpoint together with its signing secret. The object has ten fields: `id`, `created_at`, `updated_at`, `name`, `description`, `disabled_reason`, `enabled_events`, `signing_secret`, `state` and `url`. Both `created_at` and `updated_at` are date-times in RFC 3339 format. The `signing_secret` should be stored right away, since no read returns it.